A hobbyist dusts off a desk gadget that prints Claude's replies on a small LED sign. The old code, written for Claude API version `2023-01-01`, wipes the sign and shows whatever the latest streamed message contains. On a newer version, the sign flashes one word at a time and ends on just "Claude."

Claude API version `2023-06-01` made streamed completions incremental. Before it, each message repeated all the text so far: `" Hello"`, `" Hello my"`, `" Hello my name"`. That version switched to sending only the new piece: `" Hello"`, `" my"`, `" name"`, `" is"`, `" Claude."`.

The gadget now has to keep the running text itself and append every piece. In Python, where `show` is the gadget's own display function:

```python
text = ""
for piece in [" Hello", " my", " name", " is", " Claude."]:
    text += piece
    show(text)
```